Subagents and dynamic workflows are the two ways that the agent running in a Claude Managed Agents session (beta) hands work to other agents. With subagents, the agent delegates each task itself and reads what every subagent reports. With dynamic workflows, it writes a workflow, which is a program that runs many agents in the background and combines their results. An advisor is a separate option: a model that the agent consults for guidance while it does the work itself.